`client.beta.messages.create` is the Python SDK method for a Claude MCP connector (beta) request, which lets Claude call tools hosted on a remote MCP server. A minimal call to Claude Opus 5.6 sets the model, `max_tokens`, the beta flag, one server definition, one matching toolset and the messages:

```python
client.beta.messages.create(
    model="claude-opus-5-6", max_tokens=1024,
    betas=["mcp-client-2025-11-20"],
    mcp_servers=[{"type": "url", "url": "https://example/sse", "name": "example-mcp"}],
    tools=[{"type": "mcp_toolset", "mcp_server_name": "example-mcp"}],
    messages=[...],
)
```

No `authorization_token` appears in the server definition because that field is optional.